The agent builder workflow of the Long-Horizon Coding Agent Demo (anthropics/riv2025-long-horizon-coding-agent-demo, archived) takes over after a GitHub issue has been approved. It acquires a lock and invokes AWS Bedrock AgentCore. The Bedrock entrypoint then clones the repository and starts the Claude agent, which builds the requested feature by following the build plan, taking screenshots and running tests along the way.